The allow button on a connector's permission screen, the page where a person lets an OAuth client such as Claude access their account, should be a `POST` form. For sign-in with Claude, which is in beta, your cross-site request forgery (CSRF) protection needs to cover that form, using a token tied to the session. The screen has a second protection as well: other sites must not be able to show it in a frame.